A construction project manager starts a long supplier report at his office desk, then gets called out to a site. He assumes that any question Claude raises will sit unanswered until evening.

Claude Mobile, the Claude app for phones, covers that gap. A task started at a desk shows up in Claude Mobile too, where he can see how it's going, answer questions from Claude, and redirect the work from anywhere. If the client changes the scope on site, he can say so from his phone. He can also start a new task from the phone, and Claude keeps working in the cloud.

Tasks using files or apps on his office computer need Claude Desktop open. The merged chat and Claude Cowork experience is rolling out on Pro, Max, and Ultra, and is on Team and Enterprise where Chat and Cowork unified is turned on.